An engineer maintains a coding agent that shortens history in three ways, and she wants to know which ones let recent reasoning survive on Claude Fable 5.1. That model has preserved thinking on the Claude API: a prefix check compares each returned thinking block with the conversation that produced it.

All three of her methods leave thinking that fails this check:

- Turns she keeps by pausing after compaction at a token threshold.
- Turns Claude produced while her own code was writing a summary in the background.
- Turns that remain after she cuts earlier history away.

For any of them, she can delete the `thinking` and `redacted_thinking` blocks from those turns and leave the other blocks in place. Alternatively, she can set `thinking.block_binding.prefix_mismatch_behavior` to `"drop_block"` on each request that includes them, with the `thinking-binding-controls-2026-08-01` beta header. In both cases Claude reads the turns without that thinking.